While Claude is still composing a reply, a job board aggregator's scraper reports twice: first that one site is done, then that all are. The developer has to decide when these lines go out and in what shape.

The scraper is an async tool on the Claude API, a custom tool whose call was answered with a running result and gets late results afterward. Output that becomes ready while a request is in flight goes in the message after the response to that request. Several late outputs for one call are joined into one block, with a line break between texts and the newest output's `status`:

```json
{
  "type": "tool_result",
  "tool_use_id": "toolu_01",
  "content": "Job 12: site 1 of 3 scraped.\nJob 12: all sites scraped, 412 listings.",
  "status": "completed"
}
```

One exception applies: never join a late output to the call's first running result.